HealthEx, a connector that brings personal health records into Claude, is intended for patients. Its audience includes people managing chronic conditions such as diabetes, heart disease, or autoimmune illness; people coordinating care across multiple providers or systems; and those preparing for procedures, follow-ups, or second opinions. It also serves individuals navigating a new diagnosis, anyone wanting clearer explanations of labs, imaging, and notes, and biohackers or proactive wellness users. Access is limited to Claude Pro, Max, and Ultra users in the United States.